Two analysts compare profit forecasts for the same chemicals company and find a wide gap. One of them, Rosa, suspects that her colleague stripped out a one-off charge while she left it in, but neither spreadsheet says so.

The `model-update` skill in Anthropic's `anthropics/financial-services` repository has two notes that bear on this. The first tells Claude: "Always reconcile your estimates to the company's reported figures before projecting forward". Reconciliation comes first, and the forecast follows.

The second tells Claude to note any non-recurring items and whether the estimates are GAAP or adjusted. GAAP stands for generally accepted accounting principles, while adjusted figures depart from that basis, often by excluding certain items. A model updated under these instructions would name the one-off charge and label its basis, which is the information Rosa is missing.